Support staff at an online tutoring site report that Claude sometimes declines a student's request, and the logs don't show why. The developer has been searching the reply text for phrases such as "I can't" to guess when it happens.

The Claude API reports this in structured form. In the Anthropic C# SDK, a declined response has `StopReason` equal to `"refusal"`, and it then includes `StopDetails`, an object holding a category and an explanation. Given the `response` from a messages call, the code checks both fields before reading them:

```csharp
if (response.StopReason == "refusal" && response.StopDetails is { } details)
{
    Console.WriteLine($"Category: {details.Category?.Raw()}");
    Console.WriteLine($"Explanation: {details.Explanation}");
}
```

The `is { } details` pattern binds the object only when it is present. Logging those two values replaces the phrase matching and tells staff what kind of decline occurred.